An admin who says no to a Claude Enterprise member's request for more usage has not closed off every path. If circumstances change the next day, the admin can raise that member's spend limit directly. The member, for their part, can ask again immediately, since only a `pending` request blocks a new one. The declined request keeps a `null` `spend_summary`, and the Spend Limits API reports its status as `denied`.